**How to use Claude Fable 5.2**

Claude Fable 5.2 can be selected in three ways. A user can pick it in the model selector. In Claude Code 2.1.321 or later, a user can run this command:

```
/model fable
```

A developer can also call it by its model ID, for example by setting the model in a Messages API call to this value:

```
claude-fable-5-2
```